A coworking-space operator issues agent tokens under `https://id.example.com`, but its developer plans to serve the public keys from `https://keys.example.net/agents.json`. Services that read the issuer's discovery document would be sent to the wrong place, because self-hosted Claude Managed Agents gives `<issuer>/.well-known/jwks.json` as the key set's URL by default.

The setting that changes this is `agent_identity.jwks_uri` (env `CMA_AGENT_IDENTITY__JWKS_URI`), the URL that the discovery document gives for the key set. The developer sets it to the `keys.example.net` address and gives the same value to `export-issuer`, whose files get published on the web host.

Set it only when the key set is hosted somewhere other than under the issuer URL. A team that publishes keys at the default path leaves it alone. After each key change, update the key set at every URL that serves the keys.